During code review of a contract-comparison tool, a reviewer flags `claude-sonnet-4-6` in the Claude API configuration. With no date on it, he argues, the name must float to whatever version is newest, and he asks the author to find the longer, fixed form.

The author can leave the line unchanged. For the Claude 4.6 generation and later, the dateless ID is the canonical model ID for its release and maps to a single, fixed snapshot. It does not route to the latest or best-performing version.

The reviewer's confusion comes from a visual resemblance. The Claude 4.5 models have short aliases such as `claude-haiku-4-5`, which point to the most recent dated snapshot for a minor version. The string `claude-sonnet-4-6` has the same shape, yet it is not an alias: it names the Claude Sonnet 4.6 snapshot itself.